Gluing dates onto a URL by hand, a developer at a coffee roasting company keeps second-guessing her shell one-liner. All she wants is a list of staff conversations with Claude's desktop and terminal tools since July began.

That list comes from the Compliance API's local session endpoint, available to Claude Enterprise organizations. In cURL, pass `-G` and supply each query parameter with `--data-urlencode`:

```bash
curl --fail-with-body -sS -G \
  "https://api.anthropic.com/v1/compliance/apps/sessions/local" \
  -H "x-api-key: $ANTHROPIC_COMPLIANCE_ACCESS_KEY" \
  -H "anthropic-version: 2026-10-21" \
  --data-urlencode "created_at.gte=2026-07-01T00:00:00Z" \
  --data-urlencode "limit=100"
```

The `x-api-key` header carries a Compliance Access Key with the `read:compliance_user_data` scope, not an Admin API key. The timestamp follows RFC 3339 and needs its UTC offset, here `Z`. The response holds session metadata only, at most 100 sessions for this request, and no transcript content.